An accountant's automation script asks Claude to reconcile a few invoices per run, and each session ends far below the context limit. The contractor who maintains it is considering automatic summarization of earlier turns as a precaution.

The feature in question is compaction on the Claude API, which replaces a long conversation with a summary so an agent can keep going. It is configured as a `compact_20260112` edit under `context_management`; the Claude Cookbook's March 20, 2026 demo used it with the `compact-2026-01-12` beta among its betas. For this script, the contractor should skip it. Compaction is lossy, meaning specific details get summarized away, and an invoice amount is the kind of specific figure at risk. When sessions stay under the limit naturally, the extra headroom goes unused, so any lost fidelity buys nothing. Leaving that edit out of the configuration keeps every turn verbatim.